# How to write the `params` for one Message Batch request

A call to `POST /v1/messages/batches` in the Message Batches API carries a `requests` array of between 1 and 100,000 entries. Each entry pairs a `custom_id` string with a `params` object, and `params` holds ordinary Messages API creation parameters. These steps build one entry.

**1. Fill in the three required fields.** They are `model` (the model that completes the prompt), `max_tokens` (the most tokens to generate) and `messages` (the input conversation).

**2. Write the conversation.** Each element of `messages` is an object with a `role` and `content`. Claude models are trained on alternating `user` and `assistant` turns, and consecutive turns with the same one of these roles are combined into a single turn. One request can contain up to 100,000 messages.

**3. Put the system prompt in `system`.** A system prompt supplies context and instructions, such as a goal or a role for Claude. The `system` parameter sits at the top level of `params`, beside `messages`, and takes a string or an array of text blocks (`TextBlockParam`).

**4. Add optional settings only where needed.** Besides `system`, the optional fields include `thinking`, `stop_sequences`, `stream`, `speed`, `service_tier`, `output_config`, `metadata`, `inference_geo`, `diagnostics`, `container` and `cache_control`.

```json
{
  "custom_id": "lesson_12",
  "params": {
    "model": "MODEL_ID",
    "max_tokens": 1024,
    "system": "You are a patient science teacher.",
    "messages": [
      {"role": "user", "content": "Hello there."},
      {"role": "assistant", "content": "Hi, I'm Claude. How can I help you?"},
      {"role": "user", "content": "Can you explain LLMs in plain English?"}
    ]
  }
}
```

Replace the placeholder `MODEL_ID` with a real model name, then append the entry to `requests`.